When an admin's deployment of Claude for Word fails, it is worth checking how the admin role was granted. An account holding the required role as permanently active can deploy, whereas a role that is only eligible and then activated is not recognized by the Integrated apps page. Self-installation by individual users remains possible. The cause is a known Microsoft issue, tracking ID 11126536, affecting organizations that manage admin roles with Microsoft Entra Privileged Identity Management (PIM).